A marketing agency's PHP tool generates ad copy with Claude. The API key it uses isn't limited to a single workspace, and the developer needs the requests to say which workspace they belong to.

The Claude API PHP SDK offers two ways to do this for a key that isn't scoped to one workspace. The first is per call: pass `workspaceID:` on every `create()`. The second covers the whole client: a middleware, a function that each request passes through, sets the `anthropic-workspace-id` header.

```php
use Anthropic\Client;
use Psr\Http\Message\RequestInterface;
use Psr\Http\Message\ResponseInterface;

$workspaceMiddleware = function (RequestInterface $request, callable $next): ResponseInterface {
    if (!$request->hasHeader('anthropic-workspace-id')) {
        $request = $request->withHeader('anthropic-workspace-id', 'wrkspc_...');
    }

    return $next($request);
};

$client = new Client(requestOptions: ['middleware' => [$workspaceMiddleware]]);
```

The argument suits a tool whose workspace varies between calls. The middleware suits one where a client always works in the same workspace.